**Commits `faab2b6` and `dd31e95` in Zoom's virtual assistant samples**

`faab2b6` and `dd31e95` were the latest commits observed when the virtual-agent skill of the Zoom plugin, a partner-built Claude plugin in anthropics/knowledge-work-plugins, validated Zoom's two sample repositories. `faab2b6` belongs to zoom/virtual-assistant-android-sample, and its commit message references the `OpenUrl` deprecation. `dd31e95` belongs to zoom/virtual-assistant-iOS-sample, and its message references an update to the URL opening method. Both commits are dated 2024-10-16.